**How do I turn on accept edits in the Claude Code CLI?**

There are two ways. If a session is already running in Manual mode (config value `default`, the mode that asks before most edits), press `Shift+Tab` once to move to `acceptEdits`. To begin in that mode from the start, pass the flag at launch:

```bash
claude --permission-mode acceptEdits
```

Either route puts you in the permission mode where Claude creates and edits files in your working directory without prompting. The status bar shows `⏵⏵ accept edits on` once you're in it. The single keypress applies when you're coming from Manual mode.